**Who to ask before running your own Managed Agents server**

A team that wants to run a Claude Managed Agents server itself needs access first. The contact for that is the Anthropic account team, which takes requests for self-hosted Claude Managed Agents. Check your Claude Console organizations too: if one of them has access already, sign in and switch to it.